`MCP server sentry already exists in local config` is the error Claude Code returns when you add a Model Context Protocol (MCP) server named `sentry` that is already present at the same scope, local in this case. Running this command a second time produces it:

```bash
claude mcp add --transport http sentry https://mcp.sentry.dev/mcp
```

If the server is already added, skip the add step and go on to sign in with `/mcp`.